Two merges to `main` in quick succession can start overlapping `ant apply` runs, yet only one should be active at once. The CLI's built-in guard is narrow: same user, same machine, same lockfile. A GitHub Actions workflow has to serialize the runs itself, and the waiting run must start from the tip of `main` to see the `claude-lock.json` that its predecessor committed. The job setting `concurrency: ant-apply` handles the first need, and `ref: main` in the `actions/checkout` step handles the second.